# Review notes: a team runbook for host keys that Claude Desktop refuses

A teammate drafted a runbook for checking an SSH host key, the key a machine presents to identify itself, from a terminal after Claude Desktop refuses it. Four steps need changes.

**Draft: "If `ssh` asks whether to continue connecting, answer `yes`."**
The answer depends on a comparison. Type `yes` only when the fingerprint that `ssh` shows matches that machine's own. Different fingerprints, or no means of checking, mean you don't connect.

**Draft: "If `ssh` refuses an unknown key without asking, copy the `known_hosts` line over the connection."**
The connection under suspicion can't be the channel. Ask whoever manages the machine for its `known_hosts` line and receive it another way. Add it to your `known_hosts` file, set its hostname to the name that appears in `ssh`'s message, and run `ssh` again.

**Draft: "If a fingerprint in the `ssh -v -S none` output doesn't match, try once more."**
Don't connect again, and treat a fingerprint that you can't check the same way. Remove the saved key:

```bash
ssh-keygen -R "<name>" -f <file>
```

Take `<name>` from the `Host '<name>' is known` line and `<file>` from the `Found key in <file>:<line>` line under it. Anyone who keeps host keys in several files removes the key from each one, and a file that you can't change is a matter to raise with whoever manages your computer.

**Draft: "If all fingerprints match, you're done."**
Add the remaining steps. Retry the connection in Claude Desktop, and get Desktop's logs if it refuses the key again.